The delegation prompt in Anthropic's coding benchmark on Claude Managed Agents was a 113-word system prompt given to the Claude Opus 5.5 orchestrator, whose subagents ran Claude Haiku 5.5. It made little difference in the runs of October 21 to 23, 2026. With the prompt, 67.9% of attempts passed, at $3.27 USD per attempt and $4.81 USD per passed attempt. With no added prompt, 68.8% passed, at $3.35 USD per attempt and $4.86 USD per passed attempt. Both models ran at `medium` effort.